**The `check.py` setup script in the cwc-workshops building-blocks folder says my SDK is too old. Upgrading the `anthropic` package with pip should be enough, right?**

Yes. The building-blocks README in Anthropic's cwc-workshops repository gives this fix for when `check.py` reports an outdated SDK:

```bash
pip install -U anthropic
```

`check.py` is the script you run once at the end of setup for the code-along, which consists of six single-file Python programs written against the plain Messages API. The setup creates a virtual environment in `.venv`, so run the upgrade with that environment active. Then run `python check.py` again and look for three lines starting with `ok`. The code-along also needs Python 3.10 or newer.